Having inherited a comic-book production pipeline in which several agents handle script, lettering notes and continuity checks, a new hire has no mental picture of how one run unfolds. The session viewer in the Claude Console, open to Developers and Admins, lays out a Claude Managed Agents (beta) session in three parts.

The timeline minimap is a zoomable overview of activity over time. In a multiagent session every thread gets its own lane; selecting a lane shows that thread, and selecting a mark jumps to its event. The transcript presents the conversation grouped by model request. The Inspector is a resizable side panel with five tabs: Session, Events, Tools, Resources and Threads. A practical first pass is to pick the continuity agent's lane, jump to a mark, and read the surrounding transcript.